**Will a Zoom Cobrowse session survive a new tab?**

Dana runs a small support team for an online travel agency. Her customers often open a second browser tab partway through a booking, and she wants to know whether the shared browsing session with her agent can carry on when that happens.

The Zoom plugin, a partner-built Claude plugin in Anthropic's knowledge-work-plugins GitHub repository, covers this in the multi-tab persistence example of its `cobrowse-sdk` skill. According to that example, Zoom Cobrowse sessions can continue across tabs. Two conditions apply: the setup has to be configured correctly, and browser constraints have to be met.

Dana therefore shouldn't treat continuation as automatic. Her developer needs to check both the configuration and the browser constraints. The example doesn't spell out either one, and instead points readers to two references, "Features (official)" and "Get Started".